**Controlling a Phished tenant from a local Claude instance**

A user who wants to run their Phished tenant (their own Phished environment) from a local Claude instance needs a direct connection to it. Phished says on its Claude Marketplace listing that such a connection is available and covers every endpoint of its API: "You have access to all endpoints in our API." By Phished's account, that coverage is what makes it possible to essentially control Phished from Claude. The component that provides the connection is the Phished MCP server.